**Q: Is there an "update tool" block, or must I remove a tool and add it back as `search_v2` when its inputs change?**

You can keep the original name. With the `inline-tools-2026-09-15` beta header on the Claude Messages API, append a `role: "system"` message with a `tool_addition` block whose `tool_definition` uses the existing name and the new content. From that position onward, the new definition replaces the earlier one. The same step moves a server tool to a newer version.

If the definition you send is identical to the earlier one, nothing changes, so a retry that repeats it is safe. The replacement has to be the same type of tool: reusing the name of a different type returns a 400 error with `error.details.error_code` set to `tool_name_conflict`.